Subtitles from a streaming service's captioning agent get published the moment the agent stops working, and a few episodes have gone live half captioned. The pipeline equates "stopped" with "finished".

On Claude Managed Agents, `session.status_idle` says only that the agent awaits input. It might be waiting for a `user.message` in order to continue. It might instead be blocked on a `user.tool_confirmation` (approval or denial of a paused tool call) or on a `user.custom_tool_result` (the output of a tool that the client runs), or be paused because the session budget cap was reached. The `stop_reason` attached to the event gives more information on why work stopped, and the publishing step should read it first.

There is an opposite trap as well. With async tools, a call can be waiting on the client although no idle event is sent, so idle events can't be the only trigger for answering tool calls.